Kenji keeps some tweaks in his project's local settings, and his agent script has always respected them. One morning he adds a line so that the agent can use every discovered skill, and the tweaks stop taking effect.

```python
options = ClaudeAgentOptions(skills="all")
```

The cause is how two `ClaudeAgentOptions` fields interact in the Python Agent SDK. The `setting_sources` option controls which filesystem settings load, and when left at `None` it normally loads all sources. Once `skills` is set and `setting_sources` is unset, only the user and project sources load. Local settings are left out.

To keep them, Kenji sets `setting_sources` explicitly. It takes a list of `SettingSource` values, and he includes the local source along with the user and project sources that he still wants.